A stack that relied on the default 7-day idle limit had no line for it in `.env` until you added one to roll back self-hosted Claude Managed Agents on Docker Compose. Deleting that line from the running release's `.env` puts the limit back. A stack with its own limit needs the noted value written in again. Either way, the variable is `CMA_SANDBOX_WORKSPACE_KEEP`. Copy the `/workspace` files that you want before applying the change, because overdue sessions can lose them within minutes.